`client.getLiveTranscriptionClient()` is the call that gives the Zoom plugin's React `LiveTranscription` example its transcription client in the Zoom Video SDK for Web. Inside a `useEffect`, the component then asks that client for its status with `getLiveTranscriptionStatus()` and copies the `isLiveTranscriptionEnabled` field into its `isEnabled` state.

```typescript
const transcriptionClient = client.getLiveTranscriptionClient();

useEffect(() => {
  // Get initial status
  const status = transcriptionClient.getLiveTranscriptionStatus();
  setIsEnabled(status.isLiveTranscriptionEnabled);
}, [client, transcriptionClient, interimMap]);
```

The excerpt omits the event subscriptions that the same effect also sets up.